**A chart result where the numbers never arrive**

Lena's sales-chart MCP App lets Claude change the date range on screen. Her handler returns a chart image in `content` and the totals in `structuredContent`, yet the totals don't reach Claude.

This is how results from app tools work. An app tool is registered in the view (the rendered UI), and Claude reads the `text` blocks in its result's `content`. Claude reads `structuredContent`, as JSON, only when it receives no text at all from `content`. A block of another type, such as Lena's image, also reaches Claude as text, so `structuredContent` goes unread.

She puts what Claude needs in a `text` block, using the MCP Apps SDK for TypeScript:

```ts
return {
  content: [{ type: "text", text: "Showing March. Total sales: " + total + "." }]
};
```

App tools aren't available in every organization or conversation.